`local-agent-mode-sessions/.../spaces/<projectId>/memory/` holds the Markdown memory notes for one project in Claude Desktop on third-party (3P), within the application-data directory. Sessions in the Claude tab that run inside that project read the notes and update them. Starting with Claude Desktop 20.10192.0, sessions outside the project can also read these notes by default.